A vendor ships warehouse-scheduling software to customers who each bring their own cloud account. Its code sets a reasoning allowance in tokens, and the developer has been keeping a growing lookup table of which model to pick for each customer. She would prefer one default that is supported everywhere.

Claude Haiku 4.5 is that default. The setting is extended thinking, sent on the Messages API as `thinking.type: "enabled"` with `budget_tokens`, and Claude Haiku 4.5 is the only model with it available on every supporting platform: the Claude API, Amazon Bedrock, Amazon Bedrock (bedrock-runtime), Claude Platform on AWS, Claude Models on Google Cloud (Anthropic managed and Google managed), and Microsoft Foundry hosted on Azure or on Anthropic.

Claude Opus 4.5 falls short as a default because Amazon Bedrock and Foundry hosted on Azure don't list extended thinking for it.